**Q: On my very first run, payroll-prep in Anthropic's Small Business plugin has no history for my crew. So it can't flag anybody's hours yet, correct?**

That is mistaken. The skill flags any single shift over 12 hours, and that check fires on the first run with nothing on file. Its anomaly rules explain that the other hours checks need a baseline, a schedule or a stated policy to compare against, so they stay silent on a first run and a 19-hour shift would pass straight into a paycheck. The 12-hour rule catches the missed clock-out they cannot see yet. The sample flag describes a 19-hour shift and asks: "real long day, or a punch he forgot to close?"